Parallel sessions in Claude Code Desktop, the Code tab of the Claude desktop app, let you work on multiple tasks at once. A session is a conversation with Claude about your code, and additional ones are opened from the sidebar. Each can optionally have its own Git worktree. Claude Code Desktop is available on Pro, Max, Ultra, Team, and Enterprise subscriptions.